The finance export of a real-estate listing writer has a single numeric column called "cost". Its developer tried to drop the session's cost field straight into that column and got an object instead of a number. She also wondered why no fractions of a cent ever turned up.

In Claude Managed Agents, `list_cost` on the `session.usage` event is a two-field object with the shape `{amount, currency}`, and it is rounded to the nearest cent. The export should read `amount` into the numeric column and keep `currency` next to it rather than discarding it.

The rounding matters when figures are compared. In a session with several threads, each thread's `usage` has its own `list_cost`, rounded independently, and the session figure also includes session running time. The thread values therefore do not add up to the session's. The export should record the session-level `list_cost`, which is the authoritative one.